**Q: I'm sketching the architecture for an app with Claude and Model Context Protocol. I assumed my backend would be the "MCP Server", since it's a server. Is that right?**

No, in the basic Model Context Protocol (MCP) architecture your backend plays the other role. Your own server is the MCP Client. It connects to one or more MCP Servers, which are separate components that hold tools, prompts, and resources and call outside services. Your server also exchanges messages with Claude, so it sits in the middle, talking in both directions with Claude on one side and with the MCP Servers on the other. In a GitHub chat app, that means your server communicates with Claude and with a GitHub MCP Server, and the GitHub MCP Server is the part that calls GitHub.